An application that calls Claude through an SDK may want a refused request to go to another model without a hand-written retry loop at every call site. The SDK can do this through middleware, which is code wrapped around every request. A developer lists the models to try, attaches the middleware once when creating the client, and a refusal moves on to the next listed model. This beta feature is called client-side fallback.